Cowork is a workspace in Claude. It is available in the Claude Desktop app, and it can also be used on web and mobile by means of remote sessions. Remote session availability depends on the plan, so anyone who intends to use Claude Cowork in a browser or on a phone should first check whether their plan includes them.